Handing over to a successor, an engineer at a tide-chart app must explain what the hourly Access Transparency job does from start to finish. The job is `axt-verify run`, Anthropic's verifier for the transparency log (beta), and it works in this order:

1. It fetches the latest checkpoint, the signed statement that commits to every log entry so far, and verifies its signature and origin line.
2. It proves that the log is an append-only extension of the checkpoint that the previous run saved.
3. It pages through the Access Transparency events on the Activity Feed.
4. It rebuilds each event's leaves (the log entries) and verifies an inclusion proof against them.
5. It compares any event verified before with what it recorded then.
6. It saves the new checkpoint and its progress to the `--state` file, which the next run starts from.